**Q: How airtight is the `sec-default` hold on mods writing user settings in Claude Code? I assume there are gaps.**

There are. The hold that `sec-default`, Claude Code's security mod for organizations, keeps on those writes is best effort, and it covers no direct write of a managed file either. Two known limits are listed. First, a user file that links to a project, local or managed file opens that linked file. Second, the config folder is taken as first read, so a `HOME` value set before that first read moves the folder. `HOME` can be set that early by a settings `env`, or by a mod ahead of a reload of `sec-default`.